A graduate student wants to see how people instruct an AI agent to fix its own bugs when no human is watching. One real example is `prompts/DEBUGGING_GUIDE.md`, titled "Debugging Guide for Autonomous Development", in the GitHub repository `anthropics/riv2025-long-horizon-coding-agent-demo`.

The file is a prompt for the repository's coding agent. That system builds full-stack applications from GitHub issues using AWS Bedrock AgentCore and the Claude Agent SDK. The guide offers systematic approaches to solving problems and tells the agent to return to it when stuck.

She should know the repository's status before borrowing from it. It was built for the AWS re:Invent 2025 demo and is now archived and unmaintained. The code is provided as-is for reference, with no further updates, bug fixes or security patches, and issues and pull requests will not be reviewed.